**Q: An agent that signs contracts has to be error-free before you deploy it, doesn't it? That must have been Curative's standard.**

It wasn't. Curative, the health insurer that uses an agent on Claude called Gwen to negotiate provider contracts, gives a two-part best practice for agent mistakes: plan for them, and compare them with the alternative. CTO Isaac Turner said, "The bar isn't perfect." He continued, "The bar is, if you had a thousand people signing contracts, how many mistakes would they make that you regret?" In his framing, the agent's errors are measured against the regrettable errors that a large human workforce would make doing the same job.